**Decision guide: keeping an S&P Global IB/M&A tear sheet to two pages**

The Investment Banking / M&A version of the tear-sheet skill in S&P Global's plugin (GitHub repository anthropics/financial-services) targets two pages at most. Both may be filled, but nothing may spill to a third.

**Will it fit?** Claude is told to estimate the page count before rendering. If Business Relationships and M&A Activity together would exceed one full page, cutting begins.

**What goes first?** Cuts follow a fixed order, and each is completed before the next starts:

1. Omit Ownership Snapshot entirely.
2. Drop Comparable Sector Transactions while keeping the company's own M&A.
3. Compress Business Relationships to the top 3 competitors plus the top 2 each of suppliers, partners and customers, with parenthetical-only descriptors.
4. Merge Net Debt/EBITDA from the Capital Structure sub-table into the Financial Summary as a single row.
5. Reduce Trading Comps, the table of peer multiples, to 3 peers.

**What stays regardless?** Business Overview, Revenue & Segment Breakdown, the core Financial Summary and the company's own transactions in M&A Activity are never cut.

**Is there room to spare?** Then Business Relationships gets 6pt between groups and a full descriptor on each entry. Business Overview and Segment Breakdown receive the most visual weight. M&A Activity stands out through color: its headers use a #2E75B6 (Accent) fill with white bold text, the single departure from the standard #D6E4F0, so that a scanning reader notices it.

**Is the company private?** Its sheet rests on the header, business overview, financials and relationships, and the remaining parts may be sparse.